**Status vs. rating on Compliance API security posture controls: which one should my parser trust, and what about values it has never seen?**

The two fields answer different questions. `rating` is the control's result, and `status` is the reason for that result. Every status corresponds to exactly one rating, and the current ratings are `passed`, `failed`, `not_attested` and `descriptive`.

Neither list is closed, because more values can be added. When your code meets a `status` it doesn't recognize, count the control by its `rating`. When the `rating` itself is unfamiliar, treat the control as not Passed. In practice, test for the passing value explicitly instead of excluding known bad values:

```python
def is_passed(control):
    return control["rating"] == "passed"
```

This Python check ignores `status`, so a new status cannot break it.